**Q: Could you show me a minimal example of stamping some text on outgoing video with the Zoom Video SDK for Web? I learn best from code.**

Subclass `VideoProcessor`, the class that modifies frames before transmission. In the basic pattern from the partner-built Zoom plugin's Video SDK Web reference, the constructor takes `(port, options)` and passes both to `super`. The `processFrame(input, output)` method gets a 2D context from `output`, draws the original frame at `0, 0`, adds the overlay, and returns `true`.

```javascript
// video-processor-worker.js
class MyVideoProcessor extends VideoProcessor {
  constructor(port, options) {
    super(port, options);
  }

  processFrame(input, output) {
    const ctx = output.getContext('2d');
    ctx.drawImage(input, 0, 0);

    ctx.fillStyle = 'white';
    ctx.font = '24px Arial';
    ctx.fillText('Live', 20, 40);

    return true;
  }
}
```

Here `ctx.fillText` writes the word "Live" in white 24px Arial over the frame.